Months have passed since a board-game café moved its rules-explainer bot off an old bucket, and everything inside has outlived the retention period. A developer tries to remove the bucket's connection and can't, so the next thought is to strip Anthropic's permissions from the cloud side and move on.

For a bucket that served as customer-owned storage under Enterprise Frontier Safeguards (EFS, in beta) on Claude Platform, the order is specific. After you stop using the bucket, delete its storage destination if you can. When that deletion isn't possible, talk to your Anthropic account team before removing Anthropic's access to the bucket. The age of the contents makes no difference: the rule applies even once all of them are past the retention period. The developer leaves the permissions in place and contacts the account team first.